**Q: I'm curious how `add_tools()` and `remove_tools()` show up in the conversation. If I make several changes in one loop iteration, when does the model see them?**

The Anthropic Python SDK tool runner (`inline-tools-2026-09-15` beta) bundles every change you make while handling a message into a single `role: "system"` message. The changes keep the order you made them in, and that message comes directly after the turn's tool results. Changes made before you begin iterating are placed after the initial messages.

A paused turn delays things: after `pause_turn`, the runner sends the turn back exactly as received, and your changes go out with the request following that one. Any changes still pending when the run ends are never sent.